# Limiting which addresses Claude can open

A support bot looks up answers on a company's help site. So far its only limit is a prompt line asking Claude to stay on that site, and the developer wants a check in code.

Use a URL policy with the beta browser toolset in the Anthropic Python or TypeScript SDK. It is a function that checks `navigate` URLs and receives a `BetaURLContext` and the URL string. Raising `ToolError` with a message (throwing it, in TypeScript) refuses the URL. Returning nothing allows it. Pass the function to the toolset constructor as `url_policy` in Python or `urlPolicy` in TypeScript.

```python
def url_policy(context: BetaURLContext, url: str) -> None:
    if not is_allowed(url):
        raise ToolError(f"blocked: {url} is not on an allowed host")


browser = MyBrowser(backend, url_policy=url_policy)
```

`is_allowed` is your own rule, and `MyBrowser` is your `BetaAbstractBrowserToolset20260801` subclass. A clicked link or a redirect can still take the browser elsewhere.